**`claude_desktop_config.json` and MCP tasks**

A Model Context Protocol (MCP) server that comes from `claude_desktop_config.json` doesn't get MCP tasks, the long jobs such as builds or report exports that an MCP server runs itself. To use tasks with such a server, add it to the Claude Code CLI first, and then call its tool from a terminal session rather than from the desktop app.